**Changing the prompt bar color in Claude Code**

The prompt bar in a Claude Code session can take one of eight colors: `cyan`, `pink`, `orange`, `purple`, `yellow`, `green`, `blue`, or `red`. The choice applies to the current session and carries over to claude.ai/code if Remote Control is connected. The command that makes the change is `/color`. Typed alone, it chooses at random, while `/color default` resets the bar. Non-interactive mode, started with `-p`, supports the command too.